**Claude's context window in Slack**

Claude's extensive context window is one of the technical advantages that Anthropic's case study on Slack names. The study, which calls these context window capabilities "industry-leading," credits them for two things: Claude's processing of lengthy discussions, and the personalized tone and format that it provides for user interactions. The claim is Anthropic's and is made about Claude models in general, with no specific version named.